**Q: My understanding is that the same dependency list can create different license duties for a hosted service than for an app we ship, and that `/ip-legal:oss-review` accounts for this. Correct?**

Correct. The `oss-review` skill in the `ip-legal` plugin of Anthropic's claude-for-legal repository tells Claude to establish the deployment model before it classifies any obligations. The deployment model is how the software gets delivered, and the skill recognizes four: SaaS, distributed binary, internal only, and embedded. Its reason matches yours: "The same dependency list triggers different obligations depending on this." A hosted service falls under SaaS and a shipped desktop or mobile app under distributed binary, so the obligations in the memo are mapped to whichever model applies.